The Rust SDK from Anthropic is a client library that Rust applications use to reach the Claude API. Its crate is named `anthropic`. Calls through it are async, so a program awaits each one, and every request and every response is represented by a Rust type. The library is currently in beta. Until version 1.0 arrives, a minor release is allowed to include breaking changes, which means an update from one minor version to the next may require edits to calling code.